**Is base price times the caching multiplier my final per-token cost?**

*Forecasting spend for Claude Haiku 5.5. That formula looks suspiciously tidy.*

Not always. The prompt caching multipliers for cache writes and cache reads stack with other pricing modifiers, such as the Batch API discount, long context pricing and data residency.

Claude Haiku 5.5 adds another factor, because it is priced by prompt length, with one set of prices up to 100,000 tokens and another above that. Cache reads and cache writes both count toward the request's prompt length. A request that reads 90,000 tokens from cache and adds 20,000 uncached tokens totals 110,000, which lands in the upper tier. There, cache reads cost $0.05 / MTok instead of $0.01 / MTok, and base input costs $0.50 / MTok instead of $0.10 / MTok.